A car dealership's marketing lead wants sales staff to appear in front of a showroom picture during online demos instead of their home offices. The agency developer embedding those calls works with the Zoom Meeting SDK Web Client View and its global `ZoomMtg` object, where this feature is the virtual background.

The Client View skill in the Zoom plugin for Claude shows four methods:

```javascript
ZoomMtg.isSupportVirtualBackground({
  success: (data) => console.log(data.result.isSupport)
});

ZoomMtg.setVirtualBackground({ imageUrl: '...' });

ZoomMtg.getVirtualBackgroundStatus({
  success: (data) => console.log(data)
});

ZoomMtg.lockVirtualBackground({ lock: true });
```

`isSupportVirtualBackground` checks for support, and the answer is at `data.result.isSupport`. `setVirtualBackground` applies the picture given as `imageUrl`. `getVirtualBackgroundStatus` passes the current status to its `success` callback. `lockVirtualBackground({ lock: true })` locks the virtual background and is a host action.